A property-management company uses one Claude API key for two jobs on Claude Opus 5.5: a live chat for tenants, and an overnight agent loop that sorts maintenance tickets. The engineer wants a single figure for how often Claude's earlier reasoning gets invalidated, so he plans to pool samples from both.

He should keep them apart. Preserved thinking ties each `thinking` block to the `system` prompt, `tools` and earlier messages that produced it, and breaks come from the harness, the code that builds and replays requests. An interactive chat path and a background agent loop are different harnesses even when they share a key.

In a preserved-thinking migration these are distinct traffic classes, and the work runs per class. He profiles the breaks for tenant chat and for the overnight loop separately, applies fixes to each, and validates each on its own.